Omar's overnight test hung for hours because one agent sat waiting for a peer that had already quit. He maintains data pipelines and wants waits that always come back, plus a way to tell a waiting agent from a working one.

The Claude Cookbook's async multi-agent orchestration recipe (Python, asyncio) implements its `wait_for_message` tool with a time limit. Here `hub` is the shared object that keeps an `asyncio.Event` and a status per agent:

```python
hub.status[name] = "idling"
try:
    await asyncio.wait_for(hub.event[name].wait(), timeout=60)
    out = "woke: new messages"
except TimeoutError:
    out = "woke: 60s timeout"
hub.status[name] = "active"
```

The agent's status reads "idling" during the wait. If a message sets the event, the tool result is "woke: new messages". If 60 seconds pass first, it is "woke: 60s timeout". In both cases the status returns to "active" and the agent's loop goes on.